A team whose grading pipeline already writes results in its own directory structure does not have to rearrange files into `.claude/hillclimb/<flow>/` to get a hillclimb report. Two steps are enough. First comes a function that reads the team's data and builds a dict conforming to the hillclimb state schema (v2), where `metrics`, `variants` and `examples` are the required top-level fields. Second comes a direct call to the renderer, the same one-liner found in `build-report.mjs`:

```
render.render(state)
```